A call to `client.files.upload()` in the Anthropic Python SDK (0.124.0 or later, no beta header) stores a file with the Claude Files API and returns an object describing it. On that object, `id` is the file ID and `size_bytes` is the size in bytes.

```python
import anthropic

client = anthropic.Anthropic()

uploaded = client.files.upload(
    file=("report.pdf", open("report.pdf", "rb"), "application/pdf"),
)
print(f"File ID: {uploaded.id}")
print(f"Size: {uploaded.size_bytes} bytes")
```

The shorter form `client.files.upload(file=Path("report.pdf"))` uploads from a path.